Whoever builds an evaluation suite for a Claude-based product usually carries context that an outside reviewer lacks. A deadline may have shaped the design, a constraint may have ruled out an option, or a trade-off may have been made on purpose. A reviewer who scored the builder's work without that knowledge would risk flagging justified decisions as mistakes. For this reason the eval audit report, the summary of problems found when checking whether an eval is sound, has a narrower purpose: it raises items that deserve another look and leaves assessment of the author out of it.